`--teleport` is the Claude Code CLI flag that pulls a cloud session into your terminal. It covers the only handoff direction the CLI offers, from cloud to terminal: an existing terminal session can't be pushed to the cloud. The Desktop app has its own route in the other direction. For a local session in its Code tab, the **Continue in cloud** item in the session menu sends that session to the cloud.